A sales-email drafting tool runs on `claude-sonnet-5-6`, and its developer copied the same model name into the script that grades the drafts. She wants the grading to run on every pull request.

The grading model in an eval is called the judge, and the exact model under test should not serve as its own judge. The options are the same whether the judge scores one output against a rubric (pointwise) or picks between two outputs (pairwise). `claude-haiku-5-5` is cheap and fast enough to run on every PR. `claude-sonnet-5-6` is a balanced middle. `claude-opus-5-6` is worth its cost when the criteria are nuanced enough that a weaker judge would miss the point. For her per-PR runs `claude-haiku-5-5` fits, and `claude-opus-5-6` is the alternative if her criteria prove subtle.